Scores for a Claude wedding-speech writer are sitting in `results.jsonl`, and the founder wants something readable to show a co-founder. His plan is to template a quick web page of links. The Claude API skill's eval workflow rules out a hand-rolled HTML index, because it already has two report builders in `shared/evals/report/`: `build-report.mjs`, the full viewer, and `build-report-lite.mjs`, a single static page.

Both read the same flow directory, `.claude/hillclimb/<flow>/`, and both write the same `trajectory/scores.tsv`. The report that they build is the eval's deliverable. Which builder runs depends on what is on disk: the full one if it sits beside the lite one in the extracted skill directory, otherwise the lite one, which is always extracted. Either runs with `node` or `bun`.